**Q: All my Claude Agent SDK sessions are just IDs like `5b3f2c1a-8d4e-4f6b-9a7c-2e1d0f9b8a6c`. I figured there's no built-in way to label or group them. True?**

Not true. Both SDKs provide functions for looking up and mutating individual sessions.

In Python, they are `get_session_info()`, `rename_session()` and `tag_session()`. The TypeScript equivalents are `getSessionInfo()`, `renameSession()` and `tagSession()`.

The info function looks up a single session. Renaming gives a session a human-readable title, and tagging lets you organize sessions by tag. For enumerating the sessions on disk in the first place, there is a separate function: `list_sessions()` in Python or `listSessions()` in TypeScript.